**We have `CLAUDE_CODE_DISABLE_1M_CONTEXT=1` in our environment. I assumed Sonnet 5 would still compact around 400K like everyone says. Is that right?**

No. The 400K default applies to current native 1M models in general, but that variable changes the threshold. With `CLAUDE_CODE_DISABLE_1M_CONTEXT=1` set and no auto-compact window of your own, Claude Code sessions on models with a native 1M context window, such as Sonnet 5 and the Fable models, compact at the 200K boundary. The auto-compact window is how full the context can get before Claude Code compacts the conversation. To confirm the value for your session, run `/autocompact` with no value. If you work in cloud sessions, keep in mind that they can compact before this threshold.